A community theater's volunteer treasurer signs in to the group's accounts with a password she also uses elsewhere, plus a code texted to her phone. She assumes the text message makes her safe and asks whether anything better exists.

In "Preparing your security program for AI-accelerated offense", Anthropic recommends that people and small organizations without a security team use passkeys or hardware security keys on every account that supports them. It gives the reasons in one line: "SMS codes can be intercepted and passwords get reused; a hardware key cannot be phished." Both weaknesses describe her current setup. The treasurer goes through each account, checks whether it accepts a passkey or a hardware security key, and sets one up wherever the option is supported.